**Q: My coworker published our Sign in with Claude app, and I haven't heard anything. Who gets told the outcome, and what can it be?**

Ask your coworker: Anthropic usually emails the result to whoever published the OAuth app. Some apps are approved immediately. The rest carry the status **In review**, and test users can continue signing in while they wait.

The review ends in one of two ways. **Active** means that any Claude user can sign in. **Not approved** leaves sign-in limited to test users, and to request another review you contact [Anthropic support](https://support.claude.com/en/articles/9015913-how-to-get-support). Organizations that Anthropic invoices are an exception, since their app is live as soon as they publish it. Sign in with Claude is a beta service.